`multiagent_20261001` is the `type` value of the `multiagent` block that makes a Claude Managed Agents (beta) agent a coordinator. Its `subagents` part enables delegation and lists the roster under `predefined_agents`, where `{"type": "self"}` stands for copies of the agent. Its `workflows` part keeps dynamic workflows enabled. The Python SDK sets the `managed-agents-2026-04-01` beta header automatically on this call.

```python
agent = client.beta.agents.create(
    name="Research assistant",
    model="claude-opus-5-6",
    system="When a request splits into independent sub-questions, delegate each to a copy of yourself. When a request needs dozens of sources read, start a workflow run.",
    multiagent={"type": "multiagent_20261001",
                "subagents": {"type": "enabled", "predefined_agents": [{"type": "self"}]},
                "workflows": {"type": "enabled"}},
)
```